# Alert routing spec for an automated Claude Enterprise sign-out integration

Our security tooling calls the Admin API endpoint `POST /v1/organizations/users/{user_id}/sign_out`, which is in beta for Claude Enterprise. This spec says who hears about each failure.

| Response | Cause | Route |
| --- | --- | --- |
| 429 | The organization exceeded the rate limit shared by Admin API endpoints. | Retry automatically when `retry-after` says to. |
| 503 | A service that the request needs is temporarily unavailable. | Retry automatically. |
| 401 | The key is missing, invalid, or deleted, or it was created for a parent organization and isn't bound to one organization. | Key maintainer |
| 403 | The key doesn't have `write:members`. | Key maintainer |
| 400, no `anthropic-beta` value | The header `anthropic-beta: admin-user-sign-out-2026-10-08` was omitted. The message names the value. | Integration developer |
| 400, malformed ID | The path `id` doesn't start with `user_`. | Integration developer |
| 400 `organization_not_enrolled_in_beta` | The endpoint isn't available to this organization. | Organization administrators |
| 400 `cannot_sign_out_primary_owner` | The target is the primary owner. | Incident responder |
| 404 | The organization has no member with that ID. | Incident responder |

**Why two rows retry without a human.** Repeating the request does no harm. After a 503, everything ended so far remains ended, and the next attempt finishes the remainder. An attempt that finds nothing left still returns 200, and a later attempt ends any session, trusted device, or OAuth token that the person acquired after the first.

**What to inspect when 429s persist.** Sign-out has no separate limit, so the pressure may come from other Admin API jobs in the same organization.

**Why 401 and 403 carry different alert text.** A 401 points to the key itself or its organization binding. A 403 points to the missing scope.